The word `gateway`, as the Helm chart for a Claude Enterprise MCP tunnel uses it, covers both the Kubernetes pods of the tunnel stack and the proxy that runs in them. It shows up in chart values such as `gateway.replicaCount`, `gateway.config.routes`, and `gateway.image`. Although the pods share the proxy's name, they hold more than the proxy: every pod also runs the tunnel client.